**Detect and Adjudicate compared: rules and judgment in the Claude for Healthcare fraud-detection skill**

The fraud-detection skill in Anthropic's experimental Claude for Healthcare plugin gives different powers to its first two stages.

| | Detect | Adjudicate |
|---|---|---|
| Method | 22 deterministic detectors, D1–D22 | An LLM judge applied to each finding |
| Model use | Zero model calls | Claude |
| Scope | NCCI PTP/MUE coding edits, OIG/state exclusions, impossible days, global-period unbundling, opt-out billing, TPL (third-party liability) | Gray-area detectors D2 unbundling, D4 medical-necessity, D7 outlier, D13 global-period |
| Power over findings | Raises them, each with a source-row id | May dismiss or downgrade; may never add one or change a dollar |
| Control | Citation gate | Dollar audit |

The citation gate sits in Detect. A finding that cannot cite its NCCI, PFS (fee schedule), LCD (local coverage determination) or LEIE (exclusion list) source row is dropped before the model sees it. According to the skill's README, every dollar traces to a deterministic source row, and every adjudication cites the policy text it relied on.

Adjudicate handles questions that rules cannot answer, such as whether a modifier-59 pair was clinically distinct, whether an outlier in utilization reflects case mix, or whether a secondary diagnosis meets the LCD. The dollar audit requires that exposure after adjudication always be less than or equal to the tier-1 floor, the exposure found by the deterministic stage.

That deterministic floor can run alone. The arguments are the claims database, the reference version and the line of business, and the result is `referrals.json` in the run directory:

```bash
node scripts/screen.js "$CLAUDE_HEALTHCARE_DATA/fraud-detection/data-cache/corpus.duckdb" 2026q3 medicaid
```